**Building a lookup table from project ID to project name for a cost dashboard. Is there one endpoint for all IDs?**

The right call depends on how the ID begins. Reports by project from the Usage and Cost Analytics API (beta header `analytics-usage-cost-2026-08-24`) contain two kinds of ID:

- `chan_` prefix: call Get Project Usage, not Get Chat Project Usage. Private, deleted, and unnamed projects come back without a name.
- `claude_proj_` prefix: Get Chat Project Usage can return the name, provided the project had chat activity in the date range you request.

Allow for two IDs per project in your table, because reports can list a project that was upgraded under both a `claude_proj_` ID and a `chan_` ID.